"All Events Are the Same" is one of the misconceptions named in "Retrieve Meeting Details and Subscribe to Events", a guide in the partner-built Zoom plugin for Claude. The guide states that different Zoom event systems provide different event types, and it lists separate entries for Webhooks, WebSockets, the Meeting SDK and RTMS. Its solution is to choose the right event system for the use case, using its comparison of the patterns.